A designer named Joon restyled his agency's client site last week. Since then, the meeting embedded in the site opens without its row of buttons, and nobody can find the controls.

His stylesheet is a likely suspect. The troubleshooting guide for the Zoom Meeting SDK, included in the partner-built Zoom plugin in Anthropic's `knowledge-work-plugins` repository, lists global CSS resets as a possible cause of a missing toolbar or missing controls on the web. A global reset is a rule that applies to every element on the page, Zoom's interface included. The guide names one rule to avoid:

```css
* { margin: 0; }
```

Its advice is to scope styles to your own app. Joon searches his stylesheet for rules like this one and rewrites them to target only the agency's part of the page, leaving Zoom's elements untouched.